**Which spending ceilings are checked when a customer pays?**

*Looking for the full list, theirs and ours.*

For a Claude API request charged to a customer through Linked billing, a beta feature of Claude Platform OAuth, three controls apply:

- The monthly spend cap that the customer can set for your app.
- The monthly spend limit of the customer's Claude organization.
- The monthly spend cap of your own organization's usage tier.

One category is skipped: spend limits that you configure for your organization and its workspaces don't apply to these requests. The usage tier cap also works in a particular way. Customer-billed usage doesn't count toward it, yet once your organization reaches it, those requests are refused along with all the others.